Five Opus models on the Claude API bill $5 per million input tokens and $25 per million output tokens. Their prompt caching rates match too: reading a cached prompt prefix costs $0.50 per million tokens, while storing one costs $6.25 per million in the 5-minute cache or $10 per million in the 1-hour cache. The models in this price group are Claude Opus 4.5, Opus 4.6, Opus 4.7, Opus 4.8 and Opus 5.